**So my Zoom Team Chat integration can already fetch a message. Now I'd love it to add an emoji reaction, flag the message as read, and pull the replies. Where do those calls live?**

All three are sub-paths of the message path `/chat/users/{userId}/messages/{messageId}` in the Zoom Team Chat API:

```
PATCH /chat/users/{userId}/messages/{messageId}/emoji_reactions
PATCH /chat/users/{userId}/messages/{messageId}/status
GET   /chat/users/{userId}/messages/{messageId}/thread
```

The first reacts to a chat message (`reactMessage`). The second marks the message read or unread (`markMessage`), so one endpoint covers both directions. The third retrieves a thread (`retrieveThread`). The Zoom plugin's `team-chat.md` reference in anthropics/knowledge-work-plugins lists them under the Chat Messages tag, relative to the base URL `https://api.zoom.us/v2`.